**A conversation about spend and capacity on Claude Models on Google Cloud (Anthropic managed)**

Priya works in finance operations, and Marco runs the platform team.

**Priya:** I need usage and cost numbers for our Claude organization. Where do they come from?

**Marco:** The Usage and Cost Analytics API. It's in beta. On our platform the paths are `/v1/organizations/analytics/usage` and `/v1/organizations/analytics/cost`.

**Priya:** An old notebook of mine calls `/v1/organizations/usage_report/messages`.

**Marco:** That's the usage endpoint of the Usage and Cost API, the legacy API for this data. You can call it on Google Cloud. For cost figures, use the analytics cost path.

**Priya:** Do I need one of those `sk-ant-admin...` keys?

**Marco:** No. Admin API requests on this platform use the platform's own credentials, and they go to the organization-level base URL. Claude Platform on AWS follows the same pattern with its own credentials and base URL. Both clouds offer the two beta analytics paths, telemetry destination endpoints, and create, get, list, update and archive on `/v1/organizations/workspaces`.

**Priya:** I'd like each workspace's rate limits next to its spend.

**Marco:** The Rate Limits API covers that. Call `GET /v1/organizations/rate_limits` for the organization and `GET /v1/organizations/workspaces/{workspace_id}/rate_limits` for one workspace.

**Priya:** Could my job lower a workspace's limit when spend climbs?

**Marco:** The Rate Limits API in general can set workspace rate limits, but the endpoints listed for Google Cloud are the two that read them. Design the job to report.

**Priya:** And your team's traces?

**Marco:** Those are separate. The telemetry destinations API sends OpenTelemetry traces to our observability platform, and its endpoints are callable here too.